**Q: No upgrade involved here. We run one release of self-hosted Claude Managed Agents and want the database back to an earlier backup. The restore steps keep saying "old release" and "new release", so which is which for us?**

Both terms mean the release you're running. Restoring without changing releases is supported, and you follow the same steps. Wherever a step says "old" or "new", substitute your current release.

Staying on one release doesn't make the operation gentler on your data, though. The restore still throws away everything that clients have written since the backup started, just as it does during an upgrade rollback.